Deleting configuration is how you bring back risk detection that a setting turned off on a self-hosted Claude Managed Agents server. With Docker Compose, open `.env`, drop any line that sets `CMA_RISK_DETECTION__SERVE`, and carry out the Docker Compose restart step. In the settings file, the entry to take out before applying the change is `risk_detection.serve`, when it is `false`.